**We split our agent's 60 strict tools across several requests and trimmed optional parameters to fit the limits. Is that workaround needed on Claude Opus 5.6?**

You can drop it. Claude Opus 5.6 has higher schema complexity limits than Claude 5.5 and earlier models. A single request can carry 256 strict tools (tools marked `strict: true`), up from 20, so all 60 of yours fit. The limits on optional parameters and union-type parameters don't apply to Claude Opus 5.6 either.

The remaining JSON Schema limitations for structured outputs and strict tool use are still in force. For example, every object in a strict tool's `input_schema` must set `additionalProperties: false`, and most keywords that aren't part of JSON Schema return a 400 error.